**Q: How do I see what Claude changed in my Office files before it sticks?**

Anthropic says that every edit in Claude for Microsoft 365 is reviewable, and it names a mechanism for three of the apps. Word shows the edits as tracked changes. Excel highlights the cells. Outlook holds drafts, which wait for you. Anthropic states the general rule as "Nothing goes out or gets saved until you say so." That rule covers two actions, sending and saving, and it makes both depend on your decision. In Outlook specifically, drafts and calendar invites open in the native compose form until you click send.